Seed-catalog entries at a garden retailer follow a schema that carries a home-made `x-order` key, which tells the website how to arrange fields. Sent as `response_format` through Claude's OpenAI SDK compatibility layer, the schema worked on one model and drew a 400 error on a newer one.

The model explains the difference. Except on Claude 5.5 and earlier models, a `response_format` schema in this layer can't contain a keyword that isn't part of JSON Schema, and a custom `x-order` is such a keyword. Removing it from the copy sent to Claude resolves that error.

`nullable` is the one exception. The layer accepts it on strings, numbers, booleans, arrays and enums, so a nullable germination-days number is fine. It still returns a 400 error on objects, next to `anyOf`, `allOf` or `$ref`, and inside `allOf`.